On Monday morning Hana, an analyst at a logistics firm, finds she can no longer do work that her custom role allowed on Friday. The help desk technician, Owen, wants to know whether the role was taken away from her and by whom.

Owen can check the Claude Compliance API activity feed. When an admin unassigns an RBAC (role-based access control) custom role from a principal, meaning the party that held the role, the feed records an `rbac_role_unassigned` activity.

```
GET /v1/compliance/activities?activity_types[]=rbac_role_unassigned
```

Three fields identify the change: `principal_id` and `principal_type` say whom the role was removed from, and `role_id` says which role it was. The `actor` field shows who acted. A page may hold fewer than `limit` entries while `has_more` is `true`, so Owen keeps paging until `has_more` is `false`.